**I have a Bedrock API key. Which fields do I fill in?**

*We're doing a small proof of concept of Claude Desktop on 3P, and someone generated an Amazon Bedrock API key for me. What does the Bedrock credentials card need?*

That is bearer token authentication, and it takes three entries:

- **Credential kind**: **Static API key**
- **AWS region**: for example, `us-west-2`
- **AWS bearer token**: your Amazon Bedrock API key

**Bedrock base URL** and **Bedrock service tier** are optional. You won't see the AWS profile or AWS SSO fields, because the card hides them for this credential kind.

The key's underlying IAM principal must be allowed `bedrock:CallWithBearerToken`, or requests return an authorization error. A bearer token is also a long-lived shared secret in the managed profile, which suits a proof of concept but isn't recommended for broad rollout.